**Side by side: the ingest, read and maintenance roles for EFS storage**

Anthropic reaches retained data in a customer-held Amazon S3 bucket for Enterprise Frontier Safeguards (EFS) through five IAM roles that the Terraform setup file creates. Three are compared here; the others are `media-erasure` and `verify`. Every folder listed also has the same grant under `safeguards-data/`.

| | `ingest` | `read` | `maintenance` |
|---|---|---|---|
| Policy | `anthropic-ingest` | `anthropic-read` | `anthropic-maintenance` |
| Folders | `slab/`, `media/` | `slab/`, `media/`, `slab-manifest/` | `slab/`, `media/`, `slab-manifest/` |
| Get objects and versions | No | Yes | Yes |
| `s3:PutObject` | Yes | No | Yes |
| Delete | No | No | `s3:DeleteObject` only |
| KMS | `GenerateDataKey`, `Decrypt` | `Decrypt` | `GenerateDataKey`, `Decrypt` |

All three KMS grants carry a `kms:ViaService` condition, so the bucket's key is usable only through S3.

Beyond `s3:PutObject`, `ingest` holds just `s3:AbortMultipartUpload` and `s3:ListMultipartUploadParts`. The `read` role can call `s3:ListBucket` and `s3:ListBucketVersions`, limited by prefix. The `maintenance` role cannot remove an object version. It reads inventory reports and bucket configuration, and it holds `s3:ListBucketMultipartUploads` in reserve: Anthropic made no such call when the file was written.

The five roles share one trust pattern. Their names come from this line, where `role_digest` is a 20-character hash of the external ID and bucket name:

```hcl
name = "anthropic-efs-${local.role_digest}-${each.key}"
```

To assume one, a caller must be an `anthropic-storage-broker-*` role in Anthropic's AWS account, belong to Anthropic's AWS organization (`aws:PrincipalOrgID`), present the bucket's `sts:ExternalId`, and set an allowed `sts:SourceIdentity`. For `ingest` that identity is `anthropic-efs-ingest`, and for `read` it is `anthropic-efs-read`.